Developers cannot pick the ID of a Claude Agent SDK session; the SDK creates its own identifier for each conversation. Callers of a hosted agent, however, address conversations by a `session_id` of their own in the request path. Some component has to translate between the two. In the Python deployment from the Claude Cookbook recipe "Hosting your agent", the server `hosting/server.py` does so with a small map from the caller's `session_id` to the SDK's internal ID.